**`DISABLE_AUTOUPDATER` in Claude Code**

`DISABLE_AUTOUPDATER` turns off Claude Code's background updates when it is set to `"1"` inside the `env` key of `settings.json`:

```json
{
  "env": {
    "DISABLE_AUTOUPDATER": "1"
  }
}
```

To verify the change on a native or npm installation, run `claude doctor` and read the `Auto-updates` line. It should show `disabled (set by env: DISABLE_AUTOUPDATER)` where it previously showed `enabled`. Blocking `claude update` and `claude install` too requires a different variable, `DISABLE_UPDATES`.